stderr, the standard error stream, is where the `ant` CLI writes the trace requested with `--debug`. The trace is the full HTTP request and response of a Claude API call, with API keys redacted. Standard output does not contain it. A shell can therefore save the trace by redirecting file descriptor 2:

```bash
ant --debug models list 2> trace.txt
```

A plain `>` redirect captures standard output only and would miss the trace.